**Do Managed Agents webhooks only work with certain Claude models?**

*I've got one agent on Opus and another on Haiku. Do I need to check webhook support for each?*

No per-model check is needed. Webhooks in Claude Managed Agents, which notify your HTTPS endpoint of major state changes such as a session going idle, are in beta on every model. An agent running `claude-opus-4-8` and an agent running `claude-haiku-4-5-20251001` have the same webhook availability, and so does one on `claude-sonnet-5`. As long as the model is one that Managed Agents supports, your choice of model doesn't decide whether webhooks are offered. The status is the same across the board too: the feature is beta for all of those models.